A finance systems developer is building a report that puts each team's Claude activity next to its spending limit. He needs an identifier that both data sets share, but the per-person activity rows he fetched show no team identifier at all.

In the Claude API's List User Activity endpoint (`GET /v1/organizations/analytics/users`), the `rbac_group_id` field is present only when the request grouped by `rbac_group_id`. His ungrouped request therefore could not return it. Adding `group_by[]=rbac_group_id` aggregates the rows per RBAC (role-based access control) group and adds the field.

Its value is the tagged group identifier, in the form `rbac_group_...`, and it matches the spelling used by the spend-limits API. He can join the two data sets on that value without converting it. The endpoint is available to organizations on a Claude Enterprise plan, and his API key must have the `read:analytics` scope.